**Two engineers talk through which Admin calls leave a log entry**

Priya and Tomás run a project on Claude Models on Google Cloud (Anthropic managed) and have never changed its logging settings.

**Tomás:** Anything that needs `roles/claude.admin` ends up in Admin Activity audit logs, doesn't it?

**Priya:** The role and the log type are separate questions. For encryption key registrations your guess happens to hold. The five `externalKeys` permissions (`create`, `get`, `list`, `update`, `delete`) come only with Admin among the predefined roles, and Google Cloud writes every route under `/v1/organizations/external_keys` to Admin Activity, reads included.

**Tomás:** And the compliance routes of the Safety Cases API?

**Priya:** Those divide. One route writes: `POST /v1/compliance/review/cases/{id}/respond`, authorized by `complianceReviewCases.update`. It closes the case, and it is logged as Admin Activity. The other four only read, and they are logged as Data Access.

**Tomás:** Which four?

**Priya:** `GET /v1/compliance/review/cases` with `complianceReviewCases.list`, `GET /v1/compliance/review/cases/{id}` with `complianceReviewCases.get`, `GET /v1/compliance/review/notices` with `complianceReviewNotices.list`, and `GET /v1/compliance/review/items/{id}` with `complianceReviewItems.get`.

**Tomás:** What does the items route return?

**Priya:** The prompts and responses of flagged messages. Its permission covers every workspace in the organization, and neither User nor Viewer includes it.

**Tomás:** So today I could find a call that fetched a key registration, but not one that opened a flagged message.

**Priya:** Correct. Data Access logs are off by default, so reads of flagged items are auditable only after we turn those logs on.